What should a list of approved Security posture attestation managers contain, email addresses or IDs? Store each person's `user_id` in your SIEM (security information and event management) system, for example as `allowed_user_ids`, and compare it with `actor.user_id` on each Compliance API Activity Feed activity. Addresses are the weaker key, since an activity carries whichever address the person had at the time of recording. That recorded address is the value of `actor.email_address`.